**Default filesystem permissions in Anthropic Sandbox Runtime (srt)**

Anthropic Sandbox Runtime (srt) treats reading and writing as two separate models with opposite starting points.

Reading is *deny-then-allow*. A sandboxed process may read everywhere by default, and an empty `denyRead: []` leaves full read access in place because nothing has been denied. The user removes broad regions with `denyRead` and can then give back specific paths inside them with `allowRead`, which takes precedence. A narrow deny such as `denyRead: ["~/.ssh"]` blocks access to SSH keys. A broad one such as `denyRead: ["/Users"], allowRead: ["."]` closes all of `/Users` except the workspace.

Writing is *allow-only*. Nothing is writable by default, and an empty `allowWrite: []` grants no write access at all. Each writable path must be listed explicitly; `allowWrite: [".", "/tmp"]`, for instance, opens the current directory and /tmp. Inside those paths, `denyWrite` creates exceptions, and here it is the deny that takes precedence.

The reversal is intentional. Because `allowRead` overrides `denyRead`, a readable region can be carved out of a denied area. Because `denyWrite` overrides `allowWrite`, a protected region can be carved out of a writable area.

The read precedence reaches all the way to the root directory on Linux. A `denyRead` of `/` combined with an `allowRead` of `/` denies nothing, since srt expands the root deny into the root's children and the allow covers every one of them.